# Design note: why MCP tasks can be unsolicited

SEP-2663, the Model Context Protocol (MCP) Tasks Extension proposal created on 2026-04-27 and now Final, lets a server answer `tools/call` with either an immediate result or a task, a handle that the client polls for the eventual outcome. The client declares the extension, and the server decides per request whether to create a task. The proposal is preserved as a record of the accepted design, with the current specification governing later changes.

**The option not taken.** An alternative proposal treated immediate results as a special case. A server could return a regular result to a task-augmented request only when tasks were supported and the client also supported immediate task results. Its appeal was that it implied no breaking changes to the initial tasks specification.

**The decision.** SEP-2663 permits unsolicited tasks in addition to immediate results. Three reasons were given: MCP was moving away from stateful protocol interactions, tasks were still experimental, and a more radical change would reduce the complexity of the overall specification. As a consequence, tasks become a first-class concept meant for all persistent operations instead of a parallel and somewhat specialized one.

**Relation to SEP-2322.** The choice happens to align with SEP-2322, Multi Round-Trip Requests, although neither proposal is coupled to the other.

**Names set aside.** The extension reserves four identifiers:

- the method prefix `tasks/`
- the notification prefix `notifications/tasks/`
- the value `"task"` for the result discriminator `resultType`
- the label `io.modelcontextprotocol/tasks`